**A streamed answer from Claude got cut off two paragraphs in. Must I throw it away and ask the whole question again?**

No, you can resume it with the Messages API, provided you saved the text as it arrived. Do it in four steps:

1. Hold on to the text received before the interruption.
2. Make a new request containing two user messages. Put the user's original question in the first. Put the saved text in the second, along with a request that Claude continue.
3. Stream the remainder of the reply.
4. Combine the saved text and the resumed text into a single reply.

Take care with the last step: the two parts need a space if the break fell between words, but not if it fell inside one.